**Q: I'm trying to pitch against whatever a prospect's leadership cares about most this year. Can the Draup for Sales plugin tell me that, and who they're already working with on it?**

Draup's listing in the Claude marketplace says that Draup for Sales reports an account's strategic priorities, which it describes as board-level priorities. Each priority comes with the incumbents tied to it, meaning the vendors already in place, and with the technology tied to it. A seller asking about a prospect can therefore see a priority together with the incumbents and technology that Draup associates with it. The answers are grounded in Draup's proprietary data. Among the typical uses in the listing is mapping incumbents before a displacement play.